One shared helper sends all of a real-estate listing app's requests to Claude. A teammate wants to switch on a beta feature and proposes adding the beta's name as one more keyword to the helper's existing `client.messages.create` call.

That change targets the wrong method. In the Anthropic Ruby SDK for the Claude API, `betas:` lists the beta features a request opts into, and it is valid only on `client.beta` methods such as `client.beta.messages.create`. The non-beta path, `client.messages.create`, is not a valid place for it. The helper needs a second route for requests that use a beta, shown here with task budgets:

```ruby
response = client.beta.messages.create(
  model: :"claude-opus-5-6",
  max_tokens: 16000,
  output_config: { task_budget: { type: :tokens, total: 64_000 } },
  tools: [...],
  messages: [...],
  betas: ["task-budgets-2026-03-13"]
)
```

Requests that need no beta can stay on `client.messages.create`.